**Timeline: how finance work on Hebbia changed across Claude generations**

Hebbia builds research and diligence software for financial professionals, including a product called Matrix. This timeline follows Hebbia's account, published on claude.com on July 13, 2026.

- **Before AI.** A deck for pitching a CEO took a junior banker 2-3 days. Credit firms paid outside teams a great deal to produce covenant reviews by hand.
- **Two or three years before July 2026.** Founding product manager Divya Mehta recalls that customer questions were defensive, centering on hallucinations and whether the math was right.
- **The pre-Opus days.** The time to a first draft of the deck compressed by 12 to 24 hours.
- **Earlier Claude Sonnet and Opus models.** Matrix could already pull out and synthesize a credit agreement's covenants, the protections a lender writes in for itself. With earlier Opus models on Hebbia, the deck took about a day end to end.
- **The codified job.** Hebbia turned the deck task into a Matrix of deterministic agentic steps that builds the final deck, financial model and internal research in a couple of minutes.
- **July 2026.** Mehta said Claude Fable 5 tightens the deck job further. With that model, Hebbia was reaching for multi-step analysis on top of covenants: comparison against live monitoring data, risk flags, and a first draft of the covenant review and an internal memo. It was also adopting the Claude Agent SDK to compose jobs as smaller, repeatable, checked steps rather than a single model run, because firms want control over which documents feed the analysis and how each step is built.

By then, Mehta said, customers were asking how to automate more of a workflow, sequence more steps, and generate ten to twenty slide decks in one click with high fidelity and consistency. She said compressing the deal lifecycle has a massive impact on a firm's ability to compete for investments.